**Where a member's project chat activity is counted**

Suppose a member sent a chat message in Chat and Cowork unified on a given day, and a report limited to one project does not show that day's activity in `chat_metrics`. The whole of the member's project activity for that day is counted elsewhere, in `chat_cowork_unified_metrics.chat`. The rule applies day by day to requests with a `project_id` filter on the Claude API's beta List User Activity endpoint, `GET /v1/organizations/analytics/users`, available on Claude Enterprise with the `read:analytics` scope.